`CLAUDE_CODE_DISABLE_BEDROCK_CONTENT_TYPE_DEFAULT` changes how Claude Code handles an Amazon Bedrock streaming response whose `Content-Type` header is missing or empty. Left unset, Claude Code assumes that a gateway dropped the header but changed nothing else, decodes the body as Bedrock's binary event stream, and streaming continues to work. With the environment variable at `1`, Claude Code reads the header-less body as server-sent events. Set it only when the gateway also re-emits the stream as server-sent events. It requires Claude Code v2.1.239 or later.